**Worked example: checking titles before uploading custom skills**

An analyst reopens a notebook that uploads three custom skills with the Anthropic Python SDK. Custom skills are directories of instructions and files that teach Claude an organization's own methods, and no two of them may have the same display title. Skills from her last session could therefore clash with the new uploads, so she checks first, using the approach from the Claude Cookbook tutorial on custom Skills (published October 15, 2025).

She asks for the workspace's custom skills with `client.skills.list(source="custom")` and walks through `.data`. Every item offers `id`, `display_name`, `latest_version_id`, `created_at` and `updated_at`. She compares each `display_name` with the titles she plans to create and gathers the matches, which she can delete later if she chooses.

```python
from anthropic.lib import files_from_dir

skill_titles_to_create = [
    "Financial Ratio Analyzer",
    "Corporate Brand Guidelines",
    "Financial Modeling Suite",
]

conflicting_skills = []
for skill in client.skills.list(source="custom").data:
    if skill.display_name in skill_titles_to_create:
        conflicting_skills.append(skill)
```

Suppose the list of conflicts comes back empty. She then uploads the first skill from its folder, with `files_from_dir` from `anthropic.lib` supplying the files and `display_name` supplying the readable title.

```python
skill = client.skills.create(
    display_name="Financial Ratio Analyzer",
    files=files_from_dir(skill_path),
)
print(skill.id, skill.display_name, skill.latest_version_id,
      skill.created_at, skill.source)
```

Those five fields come back on the created skill object. She saves `skill.id`, because a later message request takes that value as its `skill_id`.